**Q: Still on `computer_20250124` in an older desktop automation project. The Claude model I upgraded to returns a 400 for that tool type. What do I move to?**

You have two routes, depending on the model.

If it supports the computer use toolset, replace `computer_20250124` with `computer_toolset_20260801`. The same swap applies to projects using `computer_20251124`. The type string is only the first step: the migration from `computer_20251124` to the toolset involves other changes that you also need to make.

Alternatively, use the earlier computer use tool version listed for your model and platform, if one exists.

Adding the old version's beta header is not a fix, because a model that doesn't accept a version returns the 400 error with the header present too.